**At which click do I pass the point of no return when bringing a Google Cloud KMS key to Claude?**

Watch for the checkbox confirming that you have read the CMEK (customer-managed encryption keys) documentation. Both products place it in the irreversible step, and that step differs.

On Claude Enterprise, adding the key is permanent, so the checkbox appears in the **Add key** flow: you select it before **Continue**, then paste the resource name and click **Add**. On Claude Platform, the permanent action is attaching the key to a workspace, so the checkbox comes later, after **Save** and before **Confirm**.

Once that step completes, the key can't be removed or replaced, and Anthropic can't recover the protected data if the key is deleted.